After porting a language-tutoring chatbot to Claude Models on Google Cloud (Anthropic managed), a TypeScript developer copies his old secret into the new environment and notices that changing it has no effect. He asks an administrator to generate a fresh one in the Claude Console and is told that it can't be done.

Both symptoms have one cause: this platform, the Anthropic-operated Claude API reached through a Google Cloud project, has no API keys. Its SDK clients (in beta) ignore `ANTHROPIC_API_KEY`, `ANTHROPIC_AUTH_TOKEN` and `ANTHROPIC_BASE_URL`, and the Claude Console can't create keys for this organization.

The client authenticates with a Google access token from Application Default Credentials. He runs `gcloud auth application-default login`, confirms he holds `roles/claude.user` on the project, sets the project and workspace ID, and constructs the client:

```typescript
import { AnthropicGoogleCloud } from "@anthropic-ai/google-cloud-sdk";

const client = new AnthropicGoogleCloud();
```